When new sessions in Claude Desktop on third-party (3P) don't start on the model an administrator chose, three checks cover the cases where the app disregards the setting. Is there an `inferenceModels` list? Then its first entry wins. Does the provider offer the model, and is it still turned on? If not, the choice is dropped. Is the value a real model ID? Text like `sonnet` (a family name) or `Opus 5.5` (a display name) counts only if a model has exactly that ID. These are the conditions under which `defaultModel`, available from version 20.24353.0, is ignored.